A technical trainer named Jonas is preparing a short lesson on writing Claude Code slash commands and needs a handful of rules his class can remember about the optional YAML settings, known as frontmatter.

The plugin-dev plugin's frontmatter reference closes with seven best practices. Start minimal, adding frontmatter only when needed. Always use `argument-hint`, the field that documents expected arguments, when a command takes arguments. Use the most restrictive `allowed-tools` that works, for example `Read, Grep` for a read-only command. When setting `model`, choose `haiku` for speed and `opus` for complexity. Use `disable-model-invocation`, which makes a command manual-only when true, only when necessary. Write clear descriptions so that commands are discoverable in `/help`. Finally, test thoroughly to verify that the frontmatter works as expected.

Jonas can illustrate the model advice with a short sample:

```yaml
---
description: Format code file
model: haiku
---
```